**Q: How do I get bioRxiv search in Claude Code? I mostly work in the terminal.**

In Claude Code, you install the bioRxiv integration with two plugin commands. It gives Claude access to the bioRxiv and medRxiv preprint servers. First add the marketplace, then install the plugin:

```
/plugin marketplace add anthropics/life-sciences
/plugin install biorxiv@life-sciences
```

Restart Claude Code after the installation. Then verify that the server is connected by running:

```
/mcp
```

With the server connected, you can ask Claude to search, retrieve and summarize preprints, which are manuscripts that have not been peer-reviewed.